Finding out who is oncall, the exact shift window, whether an alert has fired before and how earlier occurrences resolved takes a paging or incident tool: PagerDuty, Opsgenie or incident.io. The same connection supplies page counts and ack/resolve times for the handoff between rotations. Following a single failing request through stack traces, or seeing top regressions per service and issues that first appeared in the window, takes error tracking with Sentry. These are two of the connection types that the claude-tag-oncall plugin for @Claude in Slack works best with.